# Tracing a Rivet topic in the Zoom plugin for Claude

This lookup guide covers the `rivet-sdk` skill of the partner-built Zoom plugin for Claude, which lives in Anthropic's `knowledge-work-plugins` GitHub repository. The skill's `references/source-map.md` file lists the crawled Zoom documentation behind the skill and the outside repositories it names for validation.

**When the question matches a Rivet JavaScript documentation topic,** look among the pages crawled from developers.zoom.us. For authorization, the listed path is:

```
tools/zoom-crawler/raw-docs/developers.zoom.us/docs/rivet/javascript/authorization.md
```

Other topics follow the same pattern, with only the file name changing. Deployment maps to `deployment.md`, configuration options to `config-options.md`, event shortcuts to `event-shortcuts.md`, APIs and events to `apis-events.md`, and getting started to `get-started.md`. A general page sits one level up:

```
tools/zoom-crawler/raw-docs/developers.zoom.us/docs/rivet/javascript.md
```

**When you want the TypeDoc material,** note that it was crawled from zoom.github.io rather than developers.zoom.us, and is listed as a directory:

```
tools/zoom-crawler/raw-docs/zoom.github.io/rivet-javascript/
```

**When you want the repositories listed for validation,** there are four, filed under the heading "External Validation Repos":

1. `zoom/rivet-javascript-sample`
2. `zoom/isv-rivet-starter`
3. `zoom/Rivet-Server-Sample`
4. `zoom/rivet-javascript`

Several of these names are easy to confuse. `zoom/rivet-javascript` and `zoom/rivet-javascript-sample` differ only by the `-sample` suffix, and `zoom/Rivet-Server-Sample` is the only one of the four written with capital letters. The name `rivet-javascript` appears in both lists, once as the zoom.github.io TypeDoc crawl folder and once as a validation repository.